The AWS Transform plugin is used by asking Claude to perform a migration or analysis task. Its marketplace listing gives example migration prompts: "migrate .NET Framework to .NET 8" starts a guided .NET modernization, "convert SQL Server to Aurora" plans and executes a database migration, "modernize my mainframe COBOL" transforms COBOL to Java, "move VMware to EC2" migrates virtual machines to AWS, and "upgrade Java to version 21" upgrades language and SDK versions.